Threats to a new startup come from more than direct competitors. Indirect competitors, potential acquirers, and adjacent players able to enter the space make up three further tiers. To face each threat in its real form instead of its most easily dismissed one, a founder can have Claude sort the landscape into these four tiers and then make the case that every tier is dangerous. The exercise comes from the Idea stage chapter of Anthropic's guide "The Founder's Playbook: Building an AI-Native Startup."